For a secondhand camera marketplace, a developer wants Claude to review pictures of seller listings. A free screenshot server run by an unknown party looks like a quick way to supply them.

That choice carries a risk of indirect prompt injection: instructions that reach Claude through tool output instead of from the user. With the MCP connector (beta), the Messages API calls tools on remote Model Context Protocol (MCP) servers directly, and the `mcp-client-2026-11-21` header lets images from those tools through. An image gets to Claude before the marketplace's own code has any chance to examine it, and it can contain text written to steer Claude. A filter that runs on the API response comes too late, because Claude has already received the picture.

The precaution is to connect only trusted MCP servers, so the unknown server should stay out of `mcp_servers`.